**Message bus or shared state: what actually decides it?**

Both can handle complex coordination among many agents, according to Anthropic's April 10, 2026 post "Multi-agent coordination patterns: Five approaches and when to use them." A message bus is a shared communication layer where agents publish and subscribe to events, while shared state is a persistent store that every agent reads and writes directly. The post settles the choice with one question about the shape of the work: does it flow as discrete events, or does it accumulate into a shared knowledge base? Discrete events point toward the bus, and accumulating knowledge points toward the shared store.